**`issuer_url`, `audiences` and `roles` in a self-hosted Claude Managed Agents issuer entry**

Three fields of an `auth.issuers` entry tie OIDC tokens to access on a self-hosted Claude Managed Agents server. `issuer_url` must equal the tokens' `iss` claim. `audiences` lists the values allowed in a token's `aud` claim. `roles` maps a group to `admin`, `developer`, or `user`, and the highest matching role wins.

```yaml
issuer_url: https://login.example.com/oauth2/default
audiences: [api://cma-server]
roles:
  - group: cma-admins
    role: admin
```